Midway through the afternoon, a craft brewery's developer must pull the supplier ordering tools from a Slack channel where Claude is still at work with the purchasing team. He drafts an extra step to let Claude know that the tools are gone.

Claude Tag handles that notice itself. In the Claude Tag API, which is in beta and restricted to Claude Enterprise organizations, the ordering tools are a Bundle, a named set of access with optional instructions. Once a Bundle is detached, Claude Tag tells the running sessions in that channel or workspace that their access changed. The notice has a limit: those sessions might keep the Bundle's plugins and instructions, so the brewery shouldn't count on a session in progress shedding them. Access also survives through any other attachment of the same Bundle, for example one on the workspace.